Kriti Sharma, CEO of IFS Nexus Black, said the company works "in environments where safety and compliance aren't optional." Sharma added: "If you don't build AI safety-first in our world, lives are put at risk." Anthropic's customer story on the company, which quotes Sharma, states that Anthropic's commitment to safe and reliable AI aligns with the operational requirements of industries where system failures have severe consequences.